Always allow is one of three settings that a Team or Enterprise admin can give each write tool in Claude's Microsoft 365 connector, alongside Needs approval and Blocked. With Always allow, Claude may use the tool without asking anyone first. That includes "Automatically approve" mode and some scheduled tasks, such as a cloud scheduled task set to "Automatically approve" or a Claude Code routine. Needs approval has a different side effect: scheduled tasks can lose access to tools that carry that setting.